The platform team at a sheet-music search company hands out encryption keys from an approved pool and discourages creating new ones. A developer who wants one for Claude wonders whether a key from the pool will do.

It will. An existing Google Cloud KMS key can act as a customer-managed encryption key (CMEK) after two preparations. First, give it the label `anthropic-org-<ORGANIZATION_UUID>` with the value `true`. The placeholder is your Anthropic organization ID, written in lowercase and without the `org_` prefix. Verification fails when that label is missing or isn't `true`.

Second, skip key creation and go straight to granting access. On the key itself, assign the roles Cloud KMS CryptoKey Encrypter/Decrypter and Cloud KMS Viewer to Anthropic's service account. Use only this address, never one received by email or chat:

```text
anthropic-cmek-client-us@gcp-anthropic-cmek-clients.iam.gserviceaccount.com
```